# How to fetch an artifact version's metadata with curl

These steps call the Claude API compliance endpoint `GET /v1/compliance/apps/artifacts/{artifact_version_id}`, which returns metadata for one artifact version and leaves out the content body.

**1. Have the version ID ready.** The single path parameter, `artifact_version_id`, is a string containing a tagged ID, meaning an ID whose prefix says what kind of object it names. The value looks like `claude_artifact_version_abc123`. An ID shaped like `claude_artifact_abc123` names the artifact rather than one of its versions and is not what this parameter takes. Store the version ID in the shell variable `ARTIFACT_VERSION_ID`.

**2. Have the key ready.** Put your compliance API key in `ANTHROPIC_COMPLIANCE_API_KEY`. The request below sends it as a Bearer token in the `Authorization` header.

**3. Set the headers.** The endpoint takes an `anthropic-version` header, whose value is a string. It also lists an `x-api-key` header, which is optional, and the request below does not send it.

**4. Send the request.**

```bash
curl https://api.anthropic.com/v1/compliance/apps/artifacts/$ARTIFACT_VERSION_ID \
    -H 'anthropic-version: 2026-10-21' \
    -H "Authorization: Bearer $ANTHROPIC_COMPLIANCE_API_KEY"
```

The version header sits in single quotes because it is literal text. The `Authorization` header sits in double quotes so that the shell substitutes the key.

**5. Read the result.** On success the status is 200 and the body is a JSON object of metadata about the version you named in the path.